A bookshop's recommendation agent will run on the back-office Mac, which needs a `/mnt` path for saved reader tastes. Those tastes are memory stores in Claude Managed Agents self-hosted sandboxes (beta on the Claude API), mounted under `/mnt/memory`. macOS defines `/mnt` through `/etc/synthetic.conf`, so the developer inspects that file first:

```bash
cat -et /etc/synthetic.conf
```

Tabs show as `^I` and line ends as `$`. If `mnt^ISystem/Volumes/Data/mnt$` is present, the step is done. If another line starts with `mnt`, he stops, because something else already defines `/mnt`. If the last line lacks `$`, he runs `echo | sudo tee -a /etc/synthetic.conf` first. Then he appends the tab-separated line:

```bash
printf 'mnt\tSystem/Volumes/Data/mnt\n' | sudo tee -a /etc/synthetic.conf
```

This creates the file if it is missing. He runs it only once, since every run appends another line.